# Hand trace: running the Claude resize helper on two images (Python)

Anthropic's reference helper predicts the `(width, height)` that Claude resizes an image to before padding:

```python
import math

def count_image_tokens(width, height):
    return math.ceil(width / 28) * math.ceil(height / 28)

def resized_size(width, height, max_edge=1568, max_tokens=1568):
    def fits(w, h):
        return (
            math.ceil(w / 28) * 28 <= max_edge
            and math.ceil(h / 28) * 28 <= max_edge
            and count_image_tokens(w, h) <= max_tokens
        )

    if fits(width, height):
        return (width, height)
    if height > width:
        resized_h, resized_w = resized_size(height, width, max_edge, max_tokens)
        return (resized_w, resized_h)
    aspect_ratio = width / height
    lo, hi = 1, width
    while lo + 1 < hi:
        mid = (lo + hi) // 2
        if fits(mid, max(round(mid / aspect_ratio), 1)):
            lo = mid
        else:
            hi = mid
    return (lo, max(round(lo / aspect_ratio), 1))
```

**Trace 1: portrait scan, 1075×1520, default limits.** The defaults describe the standard resolution tier. Each 28x28 patch costs one visual token, so the scan costs 39 × 55 = 2,145 tokens and `fits` fails on the token test. Height exceeds width, so the function calls itself with 1520×1075 and searches along the long edge. A long edge of 1307 gives a short edge of 924 and 47 × 33 = 1,551 tokens, which fits. At 1308 the short edge rounds to 925 and the cost jumps to 47 × 34 = 1,598, which fails. Swapping back yields `(924, 1307)`. In Pillow, `image.resize(resized_size(*image.size))` applies that result in one line.

**Trace 2: landscape screenshot, 1920×1080, high-resolution limits.** Models on the high-resolution tier need `max_edge=2576, max_tokens=4784`. The sides round up to 1932 and 1092, both within 2576, and the cost is 69 × 39 = 2,691 tokens. The first `fits` call succeeds and the input comes back unchanged.

Look up the model's tier before calling the helper, since the arguments must match it.